**Worked Example: A Growing Company Reviews Its Agent Practices**

Consider a hypothetical company that began with one agent and now runs several across different teams. It reviews its practices against Anthropic's guide "Zero Trust for AI agents," which ranks controls in Foundation, Enterprise and Advanced tiers.

**Finding 1: A rollback document exists, but nobody has run it.** The Foundation recovery capability, documented rollback procedures, has three parts: recording the steps to restore previous agent versions, testing those procedures periodically, and maintaining previous versions for rapid restoration. The company has done only the first. Since the guide warns that untested procedures fail when they are needed most, the company schedules periodic tests and begins retaining earlier versions.

**Finding 2: Two teams disagree about which data their agents may access.** This matches a pattern that the guide describes. Technical controls enforce only what governance defines, and without clear policies teams decide inconsistently what agents can do, what data they can reach, and who is accountable when something goes wrong.

**Finding 3: Some employees use LLM tools that IT does not know about.** The guide calls this Shadow AI and regards it as a particular risk, because those tools bypass every control in the framework. Addressing it is a Foundation item.

**Next step.** With multiple deployments running, the company targets the Enterprise governance capability, a formal governance framework with stakeholder oversight. It forms a cross-functional AI governance committee drawn from security, legal, compliance and business stakeholders, sets up approval processes for new agent deployments, creates risk assessment procedures specific to agentic systems, and commits to regular policy reviews.